**Q: In OneLogin I assumed Username and Email were basically the same thing. Could that be why our Claude Enterprise logins don't match the seats?**

Yes, that assumption is behind a common version of the problem. OneLogin profiles keep Username and Email as distinct fields, and Username may hold an employee ID or a short name. The typical mismatch has the Parameters tab, which controls SCIM provisioning, mapping the email attribute to Username, while the SAML attribute statement used at login sends the Email field. Claude needs the two strings to be identical, so the login doesn't connect to the seat. Enterprise plans and Console organizations with SCIM provisioning are the ones affected.